A smart-home assistant handles both "dim the kitchen lights" and "work out a heating schedule around our shifts." Its logs show short visible replies from the Claude API, with thinking making up most of the output.

Lower effort is the first lever when thinking dominates. Because these turns differ so much, effort can be set per message: lower for the light switch, higher for the schedule. The steepest trade is no thinking at all.

Each option trades capability directly for speed, so the developer runs the project's eval to see whether the assistant still gets requests right. Timing needs two readings: the typical wait, and the slow tail made up of the slowest tasks. The two respond to different levers, so a result for one doesn't settle the other. If the difference falls inside run-to-run noise, the honest report is "can't tell."